While setting up Claude Code cloud sessions on company hardware, Haruto copied his custom setup scripts into an ordinary writable folder on the host. A teammate asked whether code running in a session could overwrite those scripts.

It could. His scripts are lifecycle hooks, which replace stages of the runner's per-session pipeline in a Claude Code self-hosted environment (public beta on Team and Enterprise plans). Hooks run with the runner's own privileges, and the session children, the Claude Code processes the runner spawns, share that UID. Being under the same user ID, session code is not kept out of a directory that user can write to. Haruto should take the directory he passes through `--hooks-dir <path>` or `SELF_HOSTED_RUNNER_HOOKS_DIR` and either mount it read-only or bake it into the image, so that session code can't modify it.